**An eager retry collides with its own first attempt**

Retry logic that fires again quickly can resend a continue request before the original has finished on the server. On a Claude message thread (beta), both requests name the same previous response `id`, and the Messages API refuses the newer one with a 400 coded `thread_continue_in_flight`. The competing request is usually the client's own. Letting it complete yields a new `id` to continue from; the other way out is a replay, a new create request holding the full conversation.